A video studio's agent asks the studio's own code to transcode clips. While one long clip is processing, the client stops noticing anything else, and quick metadata requests pile up. After the developer adds threads, two jobs overwrite the same progress table.

Both symptoms matter in a Claude Managed Agents session with async tools, which let the agent keep working while its calls run. Slow tools belong in the background, so that the loop reading the event stream never stalls. Calls can also overlap in time, which means anything the tools share needs a guard. A Python sketch, where `transcode` and `progress` are the studio's own:

```python
import threading

progress_lock = threading.Lock()

def work(call):
    output = transcode(call)
    with progress_lock:
        progress[call.id] = output

threading.Thread(target=work, args=(event,)).start()
```

The worker then sends its `user.custom_tool_result`, while the main loop has long since returned to the stream.